**`query()` with a `/<name>` prompt in the TypeScript Claude Agent SDK**

The `query()` function from `@anthropic-ai/claude-agent-sdk` dispatches a skill directly when its `prompt` is a slash followed by the skill's name. A skill is a capability defined in a `SKILL.md` file. The call yields messages that you iterate with `for await`, and the output is in `message.result` on the message whose `type` is `"result"` and whose `subtype` is `"success"`.

```typescript
import { query } from "@anthropic-ai/claude-agent-sdk";

for await (const message of query({
  prompt: "/security-check",
  options: { maxTurns: 10 }
})) {
  if (message.type === "result" && message.subtype === "success") {
    console.log(message.result);
  }
}
```